**Which Claude Tag network setting turns off web search? And which domain entry limits what Claude does on GitHub?**

Neither exists in that form. In an Anthropic-hosted environment, web search runs on Anthropic's servers, so no network setting controls it and a Bundle's domain entries don't allow or block it. GitHub is handled separately: API requests and Git operations on GitHub are controlled by the repositories that Claude can use, so an allow or block entry has no effect on them. To change what Claude reaches on GitHub, change that set of repositories. Domain entries apply only to requests that go through Agent Proxy. You manage them with the Claude Tag API, which is in beta and available to Claude Enterprise organizations only.